Moments after a deployment script adds a new server range, the smoke test for a travel itinerary planner fails: calls to Claude from those servers return 403. The write itself succeeded, and its response shows the range, so the on-call developer suspects a bug.

Timing may be the explanation. Changes made through the IP allowlist endpoints of the Claude Admin API (beta) can take up to 15 minutes to reach traffic. In Claude Enterprise, some connections take longer. The delay covers removals too, so a range that was just deleted may not be blocked right away.

The deployment should allow for that window between `POST /v1/organizations/ip_allowlist` and the smoke test. The developer should also keep watching the applications for 403 responses after the change and add any address that was missed, by reading the list and sending it back in full with that address included.